After a certificate on a tunnel is archived through the Claude API, the response body describes a CA certificate attached to a tunnel. The request in question is Archive Tunnel Certificate, which belongs to the research-preview Tunnels API and needs `anthropic-beta: mcp-tunnels-2026-06-22`. The object that comes back has the type name `BetaTunnelCertificate`, and its JSON `type` field reads `"tunnel_certificate"`.